Any number can have two explanations: the business really is in that state, or the data behind the number is broken. A skill that cannot distinguish a healthy business from faulty data should state that openly rather than choose one reading and report it. Anthropic's Small Business plugin directs its skills to run this two-way check before they report any figure, and it is the central rule of the plugin's shared file `absent-is-not-zero.md`.